**`--health-host 127.0.0.1` breaks network clients**

`--health-host 127.0.0.1` limits the `/healthz` and `/metrics` endpoints of the Claude Code self-hosted runner orchestrator to loopback, so clients that connect to the health port over the network stop working. Check each client before setting the flag, starting with Prometheus and Kubernetes probes. If Prometheus scrapes the orchestrator from another pod or host, leave the flag unset and limit access to the health port with your own network controls. Self-hosted environments are in public beta on Team and Enterprise plans.